**A colleague mentioned "Resumable Messages" for the Claude API. Who is that for, and what changes if we turn it on?**

Resumable Messages are a beta feature for requests that can reach the server's time limit, and you have to enable them. What changes is how such a request ends. With the feature enabled, a request that reaches the limit finishes in a 200 response with `stop_reason: "server_timeout"`, in place of a `timeout_error`.

Plan your handling around that: a 200 status can now mean that the limit was hit, so your code should inspect `stop_reason` on the response. Some exceptions apply, which means you shouldn't assume that every request reaching the limit ends in the 200 form.